Onfire's connector for Claude lists six tools that deal with companies, intent and communities. The company tools are `get_company_headcount`, `search_offices` and `query_company_filings`. Intent is handled by `query_intent_signals`, and the community tools are `community_messages_sentiment` and `search_community_messages`. Onfire is an AI revenue-intelligence platform for go-to-market work aimed at technical buyers.